**Q: My Python loop gets items from `work.poller()` and passes each one to `EnvironmentWorker.handle_item()`. I figured I should keep `auto_stop` on so the item is always closed out. Right?**

That combination calls for turning it off. In the Managed Agents self-hosted SDK helpers (beta), `auto_stop` makes the work poller post a stop signal for each work item once your loop body finishes with it. `handle_item()`, the `EnvironmentWorker` method that handles one already claimed work item, posts that stop itself. So set `auto_stop` to `False` whenever your loop calls it. The option defaults to `True`, which means you have to set it explicitly.

For TypeScript, set `autoStop` to `false` when calling `handleItem()`. For Go, set `AutoStop` to `param.NewOpt(false)` when calling `HandleItem()`.